While documenting an internal tool, a technical writer named Owen needs to describe in one line what comes back when the tool fetches a Slack channel, and he has noticed that the content changes between two kinds of call.

Both calls go to the Claude API's beta Get Slack Channel endpoint, `GET /v1/organizations/claude_tag/slack_channels/{id}`, and both return a `BetaClaudeTagSlackChannel` object. That object represents a Slack channel set up for Claude Tag. What differs is the meaning of its settings. Without the `include_inherited` query parameter, the object carries the settings that the channel stores. With `include_inherited=true`, it carries the settings that apply in the channel after the levels above it are taken into account. Owen can name the one return type and explain the two readings beside it.